**When Claude misreads a visual input such as a speedometer**

If Claude reads an image incorrectly, one remedy to test is supplying a few similar images along with the answers you expect, so that it learns how that kind of input is read. A speedometer is the worked case in the Claude Cookbook's May 8, 2024 notebook on vision, where the configured model is `claude-opus-5-5` and the examples corrected the reading. Treat it as an experiment on your use case rather than a guaranteed fix, because it does not work every time. The name of this approach is few-shot prompting with images.